**System security and organizational security at Anthropic**

System security and organizational security are the two groups into which Anthropic sorts the industry-standard measures that protect data from its consumer products, such as Claude Free, Pro and Max, and Claude Code used from those accounts. Network segmentation is one example of a system security measure, and annual security and privacy training for all employees is an example of an organizational one. The published measures are not exhaustive, since Anthropic presents them as "including but not limited to" those named.